Finding artifacts' saved data in an export from a Claude Team or Enterprise organization means that a change Anthropic is making has not yet arrived there; saved data is being removed from exports. Apart from that temporary exception, a Primary Owner should expect no artifact content in the organization data export: no text, files, comments, earlier versions, or saved data, and none of the files that were uploaded to artifacts.